**`%LOCALAPPDATA%\Packages`, the srt state directory and the profile root**

`%LOCALAPPDATA%\Packages`, which holds packaged applications' data, is a protected path in the Windows (alpha) profile read grant of Anthropic Sandbox Runtime (srt). So is the library's own state directory, `%LOCALAPPDATA%\sandbox-runtime`. The library's CA key is not kept in the profile; it is in `%ProgramData%\sandbox-runtime`. Every other file directly in the profile directory is excluded except `.npmrc` and `.gitconfig`, and directories that the list does not name are not denied, just not granted.